A developer at a logistics firm uses the TypeScript Agent SDK with `CLAUDE_CODE_RESUME_INTERRUPTED_TURN`, which continues a turn that a restart interrupted. He wants a "resumed after restart" badge, but his check on every reply misses most of them, and he wonders whether failed continuations are marked at all.

The marker he needs is `resume_reason` (Agent SDK v0.3.268 or later), and Claude Code puts it on two kinds of frame, meaning the messages the SDK emits. The first is the continued turn's result, on success and error alike, whether or not that result carries `user_message_uuid`, the echoed ID of the message being answered. The second is the continued turn's reply frames, but only those that carry `user_message_uuid`. He should therefore not expect it on every reply. Reading it from the result covers failed continuations as well as successful ones.